**Q: How far back can I pull data from the Zoom Video SDK Session Quality API?**

Thirty days, according to the data retention table in the Zoom plugin's Minutes Calculation for Billing guide, which lists the retention period for the Session Quality API as 30 days. That guide recommends the Session Quality API for Video SDK usage tracking and calls it the most accurate method, using Zoom's built-in analytics.

The same table gives different periods for other data sources. Meeting data in the Reports API is kept for 12 months and participant data there for 1 month, while webhook events are marked "Store your own."